Something has to translate Claude's browser actions into real browser operations: a navigation into `goto`, a click into `click`, a screenshot into a PNG capture. With Claude's browser use tool and the Python or TypeScript SDK, that translator is a driver, and you can write one yourself. Anthropic's sample, `MyBrowser`, holds a `backend` object that wraps a browser automation library, and it also takes toolset options such as a URL policy:

```typescript
const browser = new MyBrowser(backend, { urlPolicy });
```

It is declared as `class MyBrowser extends BetaAbstractBrowserToolset20260801`, a base class that is in beta in both SDKs.